The `skills-2025-10-02` header can be added by a Claude SDK itself. On earlier SDK releases, every call through the beta Skills namespace, `client.beta.skills`, sends it, even if the caller passes no beta names at all. Staying in that namespace while migrating off the beta therefore works only on releases that no longer send the header: Python 1.2.0, TypeScript 0.122.0, Go 1.68.0, Java 2.59.0, PHP 0.45.0, Ruby 1.67.0, C# 12.44.0, and later. The standard migration step is to call `client.skills` instead.